A footnote box should be 32.5cm wide on a 16:9 slide and 24cm wide on a 4:3 slide. Those widths are examples of a broader fix for content that overflows on a pitch deck slide: give boxes explicit widths. The figures and the rule appear under content overflow in the Common Failures table of the pitch-deck skill, which Anthropic wrote to guide Claude in filling PowerPoint templates and publishes in its financial-services repository on GitHub.